**After dropping our prefill, should I keep the line `result = PREFILL + reply`?** *It rebuilt the full sentence back on Claude Opus 4.5. We're on Claude Sonnet 5.6 now.*

Delete it. Joining made sense on Claude Opus 4.5 because the response held only the continuation of your prefill, the starter text in a final `assistant` message. Once the request has no prefill, don't join the answer to the old text. Use the `text` block by itself.

Select that block by type, not position. It can come after a `thinking` block, and thinking is always on for Claude Sonnet 5.6. In the Python SDK, where `message` is the Messages API response:

```python
result = next(block.text for block in message.content if block.type == "text")
```